**`Anthropic::Client.new`: default credential resolution in Ruby**

`Anthropic::Client.new` is the constructor of the Anthropic Ruby client. With an empty argument list it resolves credentials from its environment and accepts any of these:

- the `ANTHROPIC_API_KEY` environment variable
- the `ANTHROPIC_AUTH_TOKEN` environment variable
- a profile created by running `ant auth login` with the `ant` CLI

The third option has an exception attached: the client never renews such a sign-in, through at least gem version 2.22.0.

```ruby
require "anthropic"
client = Anthropic::Client.new
```